**Decision guide: does YouTube Analytics - Automations.app fit the question at hand?**

A channel owner considering YouTube Analytics - Automations.app, a plugin in the Claude marketplace, can check the task against what the plugin's listing says it covers.

*Is the question about why a channel's numbers are moving?* That is the plugin's first stated purpose. According to the listing, it looks for the drivers behind subscribers, retention, watch time and reach, and it does so by analyzing YouTube Studio and authorized channel reports.

*Does the channel publish both short and long videos?* The listing says that the plugin makes a careful comparison between Shorts, which are YouTube's short-format videos, and long-form videos.

*Is the choice between different titles or thumbnails?* Designing title and thumbnail tests is among the tasks that the listing names.

*Is the concern visits to a website?* Website traffic measurement is also on the list. The listing claims that the plugin does this without overstating attribution, the term for assigning credit for a result to a specific cause.

*Would promotional content in the output matter?* Anyone weighing the plugin has a disclosure to take into account. The listing states that results may close with optional vendor promotion, either for Automations.app services or for Poptin signup tools. A reader who reaches a mention of either at the end of a result is looking at the kind of promotion that the listing discloses in advance.